Deal Desk, a Claude Managed Agents workshop sample, needs a history of past deals for its coordinator agent to draw lessons from, so the repository ships made-up memory entries in its `seed/` folder for the memory store. One of them recounts a 2025 deal that the acquirer walked away from, involving a fictional robotics integrator called Brightline Motion. That entry is stored at `production-ready-agent/seed/memories/brightline.md` in anthropics/cwc-workshops, a public GitHub repository from Anthropic.